**What happens if my `@beta_tool` function throws a regular `ValueError` and I don't catch it? Does Claude ever find out?**

It does. When a tool function in the Anthropic Python SDK raises a plain exception, two things happen: the exception's `repr()` goes to the model as a text error, and the exception is logged. For `raise ValueError("bad date")`, the model would read `ValueError('bad date')`, which is Python's `repr()` of that exception.

For failures you expect, raise `ToolError` from `anthropic.lib.tools` instead. It is the SDK's exception for intentional error responses, and it isn't logged. It takes either a string or a list of content blocks, which can include images. Browser and computer toolsets are the exception there, since only the text blocks of their `ToolError` are sent.